**Default `display` on models with progress updates**

Thinking `display` defaults to `"omitted"` on every Claude model that supports progress updates, including Claude Fable 5.1, Claude Opus 5.6 and Claude Sonnet 5.5. Progress updates, a beta feature of the Claude API, are `thinking` blocks holding Claude's notes between tool calls, and `"omitted"` leaves those blocks without text. Choosing another value does not promise text either: an update block can be empty under any `display` setting. An application should show nothing for an empty one.